**Why does Claude Fable 5.2 treat my own side project so cautiously?**

*I asked for a small feature. It built on top of my messy structure and then listed issues that it left untouched.*

Look at whether your prompt says who owns the code. Anthropic tested Claude Fable 5.2 on small coding tasks, and when the prompt was silent about ownership, the model tended to do two things: add to the structure already in place, and report nearby problems instead of fixing them. That describes your result. Because ownership information matters to Claude Fable 5.2, state it in the prompt, for example by saying that the project is yours.